Common Room's compose-outreach skill, part of a partner-built plugin in Anthropic's knowledge-work-plugins repository, has a formats guide that tells the writer how to open an outreach email. The opening should acknowledge the specific signal, that is, the piece of prospect activity or intent data that prompted the message. It should begin with "You", "Your team", "Saw that" or "Noticed", and not with "I". The guide's sample email starts "Noticed your team has been deep in [feature] recently".